A keep-alive request for a 5-minute Claude prompt cache entry is a copy of the previous request with two fields changed, shown below. On Claude Fable 5.2, Claude Fable 5.1 and their Mythos counterparts, send it while the application is idle, shortly before the entry would expire. It refreshes the entry's timer and is billed only as a cheap cache read, with no output tokens. `stream` must be off, because `stream: true` is rejected together with `max_tokens: 0`.

```json
"max_tokens": 0,
"stream": false
```